**Questions a team asks before enabling tool result clearing**

*What is the least we have to send?* On the Claude API, tool result clearing is a context editing strategy that removes older tool results once a conversation passes a threshold. Context editing is in beta, so the request needs the beta `context-management-2025-06-27`. Naming the strategy type is sufficient, and every other option falls back to its default. With the Python SDK:

```python
client = anthropic.Anthropic()

response = client.beta.messages.create(
    model="claude-opus-5-6",
    max_tokens=4096,
    messages=[{"role": "user", "content": "Search for recent developments in AI"}],
    tools=[{"type": "web_search_20250305", "name": "web_search"}],
    betas=["context-management-2025-06-27"],
    context_management={"edits": [{"type": "clear_tool_uses_20250919"}]},
)
```

*Must we switch models?* No. Every supported Claude model offers context editing, so `claude-opus-5-6` in this request is just one choice.

*Does our stored conversation need to mirror the cleared version?* It does not. The editing is done by the API, ahead of the prompt reaching Claude. The message list in the application stays complete and unmodified, and there is no edited copy to reconcile it with.

*What does it do to prompt caching?* Whenever `clear_tool_uses_20250919` clears content, cached prompt prefixes become invalid. Expect cache write costs on each clearing. The requests that come afterward are able to reuse the prefix that was newly cached.

*Is this the first tool to reach for in a long conversation?* For most use cases, server-side compaction is the primary strategy. Context editing suits cases that need finer control over which content is cleared.